**Refreshing extensions only when the agent is idle**

Elena develops plugins for her team's research assistant, and a file watcher refreshes them each time she saves. She doesn't want a refresh to land while the agent is working, so she tracks her own "working" flag, which is sometimes wrong.

The Claude Agent SDK for TypeScript can make that decision for her. `Query.reloadPlugins()` reloads plugins, and version 0.3.325 added `refuseIfBusy` to it, so that a host, the app running the session, can have a reload refused while the session is busy.

On 0.3.325 or later, Elena uses `refuseIfBusy` when her watcher calls `Query.reloadPlugins()` and drops the home-made flag. A refused reload hasn't happened, so her watcher should handle the refusal and ask again later.